**Webhook alerts for Managed Agents sessions**

Webhooks let you raise alerts about sessions in Claude Managed Agents (beta). Alert when a session:

- goes idle, and then check why it did
- reaches its budget, the cost cap set with `budget`
- terminates

Monitoring pairs with retention work: store the events you want to keep in your own logs, and delete sessions you no longer need.